# Test plan for a hand-written Claude Tag API client

Use these cases for a client that calls the Claude Tag API over raw HTTP and requests each page itself. The API manages Claude Tag in Slack and is in beta for Claude Enterprise organizations.

1. **Default page size.** Omit `limit`. The client must assume a page size of 20.
2. **Bounds.** Configure `limit` as 0 and as 101. Every list answers `400` outside 1–100, so the client should reject both.
3. **Order.** Confirm that the code expects newest first by `created_at`. The API provides no other order.
4. **Cursor handling.** Return a `next_page` value from the mock server. The next request must carry it untouched as `page`, with no parsing, editing, or constructing of cursors.
5. **Stable parameters.** Compare consecutive requests. Every other query parameter must match. Changing `include_inherited`, which picks stored or inherited values, returns `400`.
6. **Short and empty pages.** Serve three channels with a cursor, then no channels with a cursor. Both are legitimate, and the client must keep going each time.
7. **Termination.** Serve `"next_page": null`. This is where the loop stops.
8. **Unknown `type`.** Insert an unfamiliar string as the `type` of a guest policy, a reply mode, a setting's source, a Claude Tag Bundle target, a credential's authentication, and a domain entry's action. Each field might gain values at any time, so the client must keep the string and not fail.
9. **Unknown error code.** Return an unfamiliar `error.details.error_code`. The client must fall back on the HTTP status to decide how to handle the response.